**"Open a pull request from a ticket" in Claude Code**

"Open a pull request from a ticket" is a Claude Code prompt library entry in which Claude Code finds a ticket in your issue tracker and opens a pull request (PR) implementing it:

```text
find the ticket about the login timeout in our issue tracker and open a PR that implements it
```

It has a prerequisite. The issue tracker must already be added as a claude.ai connector or as an MCP server, the two ways of linking the tracker that this prompt supports.